**Reading the access level granted on a Claude Code Security scan project**

A member of a Claude Code Security scan project can be granted one of three roles: full, view_triage, or view. To learn which one a person received, read the entry for that access change in the Compliance API feed at `GET /v1/compliance/activities`. Entries that revoke access leave the value out, so code parsing them has to handle its absence. The value is in the optional `role` field of the `claude_code_security_scan_project_member_updated` activity.